On a new laptop, code that calls Claude Models on Google Cloud (Anthropic managed) needs a Google identity to draw access tokens from. For local development, Application Default Credentials (ADC) provide it, and the gcloud CLI handles both the setup and the test. You establish ADC with `gcloud auth application-default login`. To check the result before running your program, ask for a token:

```bash
gcloud auth application-default print-access-token
```